**Troubleshooting a skill you made in a Claude chat**

A skill is a folder with a file of instructions, SKILL.md, that Claude follows when a job calls for it. The entries below use a test skill that makes every word of a dog description start with A.

*I can't tell whether the skill or the conversation produced the result.* Test outside the chat where you built it. Start a new chat so that Claude can't see the earlier conversation and only the skill carries over. If memory is on, switch it off for that chat only, and do so before your first message. Then send "Describe a dog."

*I don't know what Claude actually wrote.* Go to the chat where the skill is being made and ask Claude to show the markdown instructions as they would appear if you opened the file. Markdown is ordinary text with a few symbols.

*I'm not sure when the skill applies.* Read the lines between the two `---` markers at the top of SKILL.md. The `description` field states when to use the skill, and `name` states what it is called. A made-up planning skill, for instance, has `name: day-planner` and `description: Use this when I ask you to plan my day.`

*Claude saved the skill before I reviewed it, and it's too long.* Give feedback in the same chat, such as "What if we only kept the first rule and nothing else?", then say "Great, create the skill." Claude should replace the saved version with the shorter one.

*Claude can't save skills for me.* Ask it for a step-by-step guide.